**Judging AI output and owning the result**

After Claude returns a piece of work, someone has to ask whether it is accurate, appropriate and of good quality, and what could be better. That critical review, which also extends to the AI's processes, behaviors and interactions, is Discernment in the 4D Framework for AI Fluency. Choosing AI systems with care, staying transparent and accepting accountability for work done with AI help all belong to responsible, ethical use, which the same framework names Diligence.